`is_subjective` and `measurements` are two fields of a nonconformance report (NCR) that limit the analysis `root-cause-capa` can run, under the NCR contract of the claude-for-manufacturing plugin in anthropics/claude-plugins-official. In both cases the skill degrades, meaning it continues with less rather than blocking. When `is_subjective` is true, it skips the computed pattern checks that need a measured characteristic and says why. When `measurements` is empty, it reasons from the condition as described, and no SPC (statistical process control) drift check is possible.